`max_tokens: 0` inside a Message Batches request is an `invalid_request_error` on the Claude API. Outside a batch, that value performs a prompt cache pre-warm, which writes the cache at the `cache_control` breakpoint without producing output. The pre-warm therefore goes out as a direct call, shown here in the Python SDK with `SYSTEM_PROMPT` holding the shared prompt:

```python
client.messages.create(
    model="claude-opus-5-6",
    max_tokens=0,
    system=[{
        "type": "text",
        "text": SYSTEM_PROMPT,
        "cache_control": {"type": "ephemeral"},
    }],
    messages=[{"role": "user", "content": "warmup"}],
)
```

The direct call should also carry the same thinking and effort settings as the requests that will read the entry.